Who does what in a law clinic that uses Anthropic's legal-clinic plugin is spelled out for each new student at the start of onboarding. Analysis is the student's job, review is the professor's (following the supervision style the clinic has set), and formatting and first drafts fall to the tool, which frees the student's hours for lawyering. Nothing generated counts as a final answer, only as a starting point. These statements come from the opening script of the ramp skill in the anthropics/claude-for-legal repository.